Before automating ticket routing, a claims department manager named Helen wants to know where mistakes will still appear, so she can decide which queues need a human spot check. An overall accuracy figure doesn't tell her.

The per-category report in the Claude Cookbook insurance ticket classifier (May 19, 2024; the Python notebook sets `claude-haiku-5-5`) does. Its best version combines RAG, meaning similar labeled tickets retrieved as examples, with chain-of-thought reasoning before the label. On 68 test tickets it scored perfect precision and recall in 8 of 10 categories.

The leftover errors sat in billing. Billing Disputes had precision 0.82, so some tickets given that label belonged elsewhere. Billing Inquiries had recall 0.67, so a third of the true inquiries were missed. If Helen's own measurements show the same pattern, the two billing queues are where reviewers should look.